**Q: So I moved everything from Claude for Government Web to Claude Desktop, and my project came over fine, but a few files I'd uploaded are gone. They all end in `.wfm`. Did the import fail?**

The import didn't fail. Those files are left out on purpose. Claude for Government release 2026.11.05.1 changed imports from Claude for Government Web into Claude Desktop to skip uploaded files whose names end in `.wfm`, because a network filter may block them. The chats and projects that held the files still import, only without the `.wfm` files, which matches what you see.